**`ProtocolError` `-32021` in a TypeScript upload server**

`ProtocolError` with code `-32021` is what Anthropic's TypeScript sample for Claude file uploads (`@modelcontextprotocol/server` 2.4.0) throws instead of running the tool when three things hold together. The call doesn't declare `upload` as an object, the file's `size` is above 0, and the file has no `data`. The error's `requiredCapabilities` names the experimental MCP extension `io.modelcontextprotocol/files`. In the code, `declared` holds the extension settings that the call declared.

```ts
const FILES = "io.modelcontextprotocol/files";

function checkUpload(params: any, declared: any) {
  const { file } = params.arguments;
  const canUpload = declared.upload instanceof Object && !Array.isArray(declared.upload);
  if (!canUpload && file.size > 0 && file.data === undefined) {
    throw new ProtocolError(-32021, "This app can't send files to this connector, so the tool didn't run.", {
      requiredCapabilities: { extensions: { [FILES]: { upload: {} } } }
    });
  }
}
```